**Q: I assumed "sycophancy" was just a joke people make about chatbots. Is it something researchers really discuss, and can a user do anything about it?**

AI researchers do use the term, and there are tactics a user can apply. Claude Academy's "What is sycophancy in AI models?" explains what AI researchers mean when they talk about sycophancy. It also describes when sycophancy is more likely to show up in conversations and gives tactics you can use to steer an AI towards truth. It is part of the "How AI works" collection, under "Capabilities and limitations," where it appears between "Why do AI models hallucinate?" and "Why does bias exist in AI models?".